A sales team might first build three small Skills for Claude: `formatting-sales-reports`, `querying-pipeline-data`, and `updating-crm-records`. Folding them into a single `sales-operations` Skill is justified only after evaluations show that the merged version performs as well as the three originals. This progression, from workflow-specific Skills toward role-based bundles once organizational patterns appear, is the Agent Skills practice of starting specific and consolidating later.